A jump in fixed input tokens is expected after upgrading a Claude desktop agent. Before the upgrade, the overhead is 466–499 system prompt tokens plus about 735 input tokens per tool definition (measured with `computer_20250124`), which holds for the beta computer use versions `computer_20251124` and `computer_20250124`. Afterward, about 4,500 input tokens pay for the member tool definitions and the tool use system prompt. That larger number belongs to `computer_toolset_20260801` declared with its default members.